**Q: We run some Claude Managed Agents sessions on cloud environments and others on our own hardware. For memory stores, what's shared between the two and what isn't?**

The request is shared. Both kinds of session attach stores through `resources` at session creation, with a ceiling of 8 stores per session:

```python
resources = [
    {"type": "memory_store", "memory_store_id": store_id, "access": "read_only"},
]
```

The mechanism behind it differs. For a cloud session, Anthropic mounts the store as a live FUSE filesystem. For a self-hosted session, your SDK worker (`EnvironmentWorker`, or its `handle_item()` / `handleItem()` / `HandleItem()`) downloads a working copy and keeps it synced. That worker must use the Python, TypeScript or Go SDK. Self-hosted memory stores aren't available on Claude Platform on AWS or Claude Models on Google Cloud (Anthropic managed).